# Case study: the spinner in a coding assistant

A developer built a coding assistant on the Claude Messages API with `claude-sonnet-5-6` and three custom tools: one that runs the test suite, one that reads files, and one that searches the repository. The test suite takes several minutes.

**Before.** A user asked for a fix, and Claude called the test tool and the file reader together. The file read finished quickly, but Claude couldn't see it. With ordinary tool calls, no result reaches Claude until the slow tool returns, even from quicker tools called at the same time. A moment later the user typed a short question about a function, and watched a spinner until the tests ended.

**The change.** The developer adopted async tools, a stable Messages API feature for this situation. The application now answers the test call immediately, reporting that it is still running, and sends the actual test output once it exists. The developer also declared the wait tool in `tools` and wrote the code that answers it.

**After.** While the tests run, three things are open to Claude that were closed before:

- calling the application's other tools, such as the repository search
- telling the user what's happening
- answering the user's next message, such as the question about the function

Once nothing remains to do or say until the results come, Claude calls the wait tool. It can also end its turn, for instance to give the user an answer. Neither choice closes the test call, which keeps running until its outcome arrives in a later message.